A brewery's label-copy generator on Claude Sonnet 4.5 has three old tweaks: a raised randomness setting, a cap on reasoning tokens, and a few opening words written on Claude's behalf. All three must come out before the move to Claude Sonnet 5.6.

Sampling parameters return errors on Claude Sonnet 5.6, so the request omits `temperature`, `top_p` and `top_k`. Thinking budgets return errors too; `thinking` is either omitted or has the type `"adaptive"`, and effort in `output_config` controls how much the model thinks. Those two changes affect Messages API code written for Claude Sonnet 4.6, Claude Sonnet 4.5, Claude Sonnet 4 or Claude Haiku 4.5.

The opening words are prefill, an assistant turn placed at the end of `messages`. Prefill also returns errors, a change for code from Claude Sonnet 4.5, Claude Sonnet 4 or Claude Haiku 4.5.